`input_tokens`, returned by `client.messages.countTokens` in the Claude API TypeScript SDK, becomes an input cost estimate when multiplied by the per-token input price. For `claude-opus-5-6`, input costs $4 per 1M tokens, which is 0.000004 dollars per token. Calling `toFixed(4)` prints the estimate with four decimal places.

```typescript
const countResponse = await client.messages.countTokens({
  model: "claude-opus-5-6",
  messages: messages,
  system: system,
});

const estimatedInputCost = countResponse.input_tokens * 0.000004; // $4/1M tokens
console.log(`Estimated input cost: $${estimatedInputCost.toFixed(4)}`);
```